A new engineer browsing the anthropics/oncall-kit repository on GitHub opens a file that looks like a pasted chat log about a build outage. She wonders whether she is reading about something that really broke.

Nothing in it happened. The file is `test-fixtures/corpus/threads/INC-2024.md`, one of the incident threads in the kit's test-fixture corpus under `test-fixtures/corpus/threads/`. Its heading settles the question:

```
# INC-2024 — 2026-05-28 (FICTIONAL — test fixture)
```

The made-up thread follows an incident from start to finish. An alerts-bot reports `runner-orphans` firing at 08:31, and a responder named Priya Shah investigates with checks such as `kubectl get nodes | grep NotReady` (read-only). She gives the root cause as "orphaned agents accumulating slowly", records the fix as "reaped; fixed teardown", and resolves the incident at +16m with metrics back to baseline.